# Code review: a forked skill with no agent named

**Submitted file, `.claude/skills/deep-research/SKILL.md`, for Claude Code:**

```yaml
---
name: deep-research
description: Research a topic thoroughly
context: fork
---

Research $ARGUMENTS thoroughly:

1. Find relevant files using Glob and Grep
2. Read and analyze the code
3. Summarize findings with specific file references
```

**Comment 1, change requested.** The frontmatter has no `agent` field, so Claude Code falls back to `general-purpose`. This field selects the subagent configuration, and with it the model, tools and permissions that the task runs under. Valid choices are `Explore`, `Plan`, `general-purpose` and any custom subagent in `.claude/agents/`. Since the task is finding and reading code, Explore fits, because its tools are optimized for codebase exploration:

```yaml
context: fork
agent: Explore
```

**Comment 2, approved.** The body gives concrete steps, which a forked skill needs. Setting `context: fork` makes Claude Code open a fresh isolated context and pass the skill content to the subagent as its prompt. A body holding only guidelines would leave the subagent with nothing actionable. Step 3 is useful too: what reaches the main conversation is the subagent's summary once it finishes, so asking for file references shapes that summary.

**Comment 3, answering the author's question about `allowed-tools`.** When a skill that defines this field is invoked, Claude gets temporary access to the listed tools without approving each use. Every tool outside the list remains subject to the baseline approval behavior in the permission settings. One exception applies: if a skill comes from an MCP server, Claude Code ignores its `allowed-tools`.